An estimate of 750k words per million tokens holds for Claude models released before Claude Opus 4.7, but it overstates capacity on the tokenizer in use now. A 1M-token context window there holds around 555k words, equivalent to some 2.5M Unicode characters. The difference comes from the current Claude tokenizer, which first arrived with Claude Opus 4.7.